A freelance data analyst is logged in to Claude Code with her Claude.ai account, yet `/schedule` is unavailable and her claude.ai connectors are gone. Last week she exported an API key in her shell for a client's script.

That key explains it. Since Claude Code 2.1.139, four features are disabled when an API credential is set: Remote Control, `/schedule`, claude.ai MCP connectors and notification preferences. The rule applies when any of these is set:

- `ANTHROPIC_API_KEY`
- `apiKeyHelper`
- `ANTHROPIC_AUTH_TOKEN`

An existing Claude.ai login does not override the rule, so logging in again would not help her. To use these features she has to unset the API key, which in her case means removing `ANTHROPIC_API_KEY` from the environment in which she starts Claude Code.